**Three ways to get test cases in the Anthropic Console, compared**

A test case supplies the input variables on which a prompt is run. For a prompt that handles support requests, the input might be an inbound customer support message. The Evaluate feature of the Anthropic Console, announced by Anthropic on July 9, 2024, accepts test cases by three routes.

| Route | Who supplies the input | How it enters the Console |
|---|---|---|
| Manual entry | The user | Added by hand |
| Import | The user | Brought in from a CSV |
| Automatic generation | Claude | Created with the "Generate Test Case" feature |

The third route comes with its own control. Users can inspect how Claude understands the generation requirements for each variable and change that understanding, which gives them finer-grained say over the test cases that Claude generates.

Once the cases exist, the routes converge. Users modify the cases as needed and then run the whole set in one click. They can also run the prompt on a single generated or hand-entered input to see Claude's response.

Anthropic contrasts this workflow with managing tests manually across spreadsheets or code: Evaluate lets the testing happen directly in the Console. The purpose, in Anthropic's account, is that trying a prompt on a range of real-world inputs can help a developer gain confidence in its quality before a production deployment.